"Relevant" and "diverse" describe well-chosen examples in a few-shot prompt, meaning a prompt that steers the model with sample content. Relevant examples mirror the actual use case closely. Diverse examples cover edge cases and differ from one another enough that Claude doesn't pick up unintended patterns. Both criteria apply when prompting current Claude models through the Claude API, including Claude 4.6 and later models and Claude Haiku 4.5.